One video has outperformed everything else a coffee subscription company has run. Its creative strategist, Dmitri, suspects there are similar clips buried among hundreds of files, some never used and some already live, but file names tell him nothing about what is in them.

The creative intelligence features of Lena, a Claude marketplace plugin by Extuitive for Meta (Facebook and Instagram) advertising, are meant for this search. According to its listing, Lena indexes every image and video in a user's library, whether uploaded or already running in their ad accounts. That index supports three ways of looking: searching by what a creative shows or says, finding look-alikes of a winner, and filtering by visual tags. Dmitri can use the listing's own sample request: "Find look-alikes of my best-performing ad."